A hotel concierge bot is moving to message threads, the append-only conversations that the Claude API stores. The developer copies over the auto-summary setting that worked on ordinary requests, including custom guidance for the summary, and gets a 400 error.

Threshold compaction (beta), which summarizes context at a token trigger, is restricted on threads. A thread accepts the `compact_20260112` edit in one form only: `pause_after_compaction` is `true` and `instructions` is absent. Setting `trigger` is allowed. Every other form returns a 400 error.

```json
"context_management": {
  "edits": [
    {
      "type": "compact_20260112",
      "trigger": { "type": "input_tokens", "value": 100000 },
      "pause_after_compaction": true
    }
  ]
}
```

The request also needs the beta headers `message-threads-2026-08-12` and `compact-2026-01-12`. This form is available on the Claude API, Claude Platform on AWS, and Claude in Microsoft Foundry.